What form should the code that runs and grades an eval for a Claude-powered app take? The answer comes from the repository itself. The code should be simple and look like what is already there, so the developer checks the existing conventions first. A project built entirely around pytest points to a pytest test, while a `scripts/` folder packed with Click tools points to a Click CLI.